Why doesn't a single loop give back printable pieces? The question comes from a developer of a Go chess-coaching app, where the SDK runs Claude's calls to a position-evaluation function while commentary is shown live. Each value from the loop turned out to be another sequence.

The beta streaming tool runner in the Claude API Go SDK, which builds messages and executes tool calls, is consumed with two nested range loops. The outer loop ranges over `runner.AllStreaming(ctx)` and yields `events` with an `err`. The inner loop ranges over `events` and yields each `event` with its own `err`. Both errors get checked.

```go
runner := client.Beta.Messages.NewToolRunnerStreaming(tools, anthropic.BetaToolRunnerParams{BetaMessageNewParams: params, MaxIterations: 5})
for events, err := range runner.AllStreaming(ctx) {
    if err != nil { log.Fatal(err) }
    for event, err := range events {
        if err != nil { log.Fatal(err) }
        fmt.Print(event.Delta.Text)
    }
}
```

In this setup `tools` is a `[]anthropic.BetaTool` and `params` is a `BetaMessageNewParams`.